**I'm adding a "browse servers" screen to my MCP host app. Should it call the official MCP Registry directly, since that's the central one?**

That's not the intended design. The official MCP Registry, currently in preview, isn't meant to be consumed directly by MCP host applications. Your app should instead consume other MCP registries, such as downstream marketplaces.

The connection to those registries goes through a REST API that conforms to the OpenAPI spec defined by the official MCP Registry. That spec is the standardized interface other registries can implement for host applications, and many downstream aggregators are expected to adopt it.